How can a tool definition show Claude that a temperature unit may be sent or left out? It can pair one sample that includes the parameter with another that omits it. In this Claude API weather tool, `unit` accepts `celsius` or `fahrenheit` and is absent from `required`, so the San Francisco sample sets it and the New York sample skips it. Both samples sit in the field named `input_examples`.

```json
{"name": "get_weather", "description": "Get the current weather for a location", "input_schema": {"type": "object", "properties": {"location": {"type": "string"}, "unit": {"type": "string", "enum": ["celsius", "fahrenheit"]}}, "required": ["location"]}, "input_examples": [{"location": "San Francisco, CA", "unit": "fahrenheit"}, {"location": "New York, NY"}]}
```